Claude Fable 5 was the go-to frontier model for systematic and coding work among Balyasny Asset Management's investment teams as of September 2026, according to the firm's Chief AI Officer, Charlie Flanagan. It was not the only model in use: the firm gives its teams guidance on when to choose Fable and when to choose other models, based on efficiency and cost.